**`caseIdentifierUUID` mode for OpenSciEd lessons**

`caseIdentifierUUID` is the identifier stored when a standard is resolved, and it also serves as a lookup mode for the Learning Commons Knowledge Graph tool `find_curriculum_lessons`. The `k12-lesson-differentiation` skill (anthropics/k12-teacher-skills) uses it for an uploaded or fetched science lesson with no recoverable position or title:

```
find_curriculum_lessons(author="OpenSciEd", caseIdentifierUUID=<uuid from step 1>)
```

Step 1 is the standard lookup. The mode is not applicable when the teacher only named the lesson. OpenSciEd lessons align to Multi-State (NGSS) standards only, so a state-specific Performance Expectation UUID with no exact crosswalk returns no results.